**Q: Do I have to validate elicitation answers myself, or do the MCP libraries help? Asking for both TypeScript and Python.**

Both help, in different ways, according to the `build-mcp-server` skill in Anthropic's `mcp-server-dev` plugin. Elicitation is how an MCP server requests form input mid-tool-call, and the user's reply is `accept`, `decline` or `cancel`. In the TypeScript SDK, `server.elicitInput()` automatically validates `accept` responses against the schema you requested, using Ajv. In Python, fastmcp's `ctx.elicit()` returns a typed discriminated union with one member for each action:

```
AcceptedElicitation[T] | DeclinedElicitation | CancelledElicitation
```

Only an `accept` response carries submitted content.